Correct trust policies do not guarantee that Anthropic can assume your roles. AWS refuses the request anyway when a resource control policy (RCP) denies AWS STS actions to principals from outside your AWS organization. That blocks access because of how customer-owned storage for Enterprise Frontier Safeguards (beta) works on Amazon S3: you create IAM roles, and Anthropic takes them on to work in Amazon S3 and AWS KMS. The requests to assume them come from Anthropic's AWS account `804820989669`.